# How to Mount a CSV in a Claude Managed Agents Session (Python)

In Claude Managed Agents, a session is a running agent inside an environment, which is a container template. You get a session by combining an agent with an environment, and your data goes in as resources. These steps assume `client = Anthropic()` and an `agent` and `env` that you have already created.

**1. Upload the file.** The Files API, a separate feature in beta, stores the dataset and returns an ID.

```python
from pathlib import Path

DATA_PATH = Path("example_data/data_analyst_agent/sales_data.csv")
with DATA_PATH.open("rb") as f:
    dataset = client.beta.files.upload(file=(DATA_PATH.name, f, "text/csv"))
```

**2. Create the session and mount the file.** The `mount_path` is an absolute path inside the container.

```python
MOUNT_PATH = f"/mnt/session/uploads/{DATA_PATH.name}"
session = client.beta.sessions.create(
    environment_id=env.id,
    agent={"type": "agent", "id": agent.id, "version": agent.version},
    resources=[{"type": "file", "file_id": dataset.id, "mount_path": MOUNT_PATH}],
    title="Sales analysis",
)
```

This call binds the agent, the environment, and the mounted file together. Supplying the agent's `id` and `version` reuses the versioned agent that already exists.

**3. Drive the session.** From here your application works through events, the messages exchanged with the agent. It sends them and reads back the stream. The task itself goes in a `user.message` event, whose text can name the mount path.

**4. Watch it run.** Open the Console and look under Sessions for a live view of every event, tool call, and token count. The trace for a given session is at `https://platform.claude.com/sessions/{session_id}`.